**Anatomy of an Outreach Approval in the outreach-composer Skill**

Anthropic's Small Business plugin, published in the GitHub repository anthropics/knowledge-work-plugins, includes a skill called outreach-composer. It works with outreach sequences, which are series of messages sent to a prospect over several weeks. The skill's output template tells Claude to present a sequence to the business owner for approval before anything queues. The layout rests on one assumption about the reader: the owner reads message one closely and skims the rest.

The template has four parts, in a fixed order.

First comes the heading "Outreach — <who it's for>" with two labeled lines. "Voice:" gives one line on what voice was matched, or says that a profile was just built. "Hook:" names the specific thing the outreach is grounded in, along with where it came from.

Message 1 follows. It sends immediately and is the only message printed in full, with subject and body.

The remaining messages are compressed into a table, and their full text is available on request:

```
| # | Day | Subject | Angle |
|---|---|---|---|
| 2 | +4 | <subject> | <one line> |
| 3 | +11 | <subject> | <one line> |
| 4 | +21 | <subject> | <one line> |
```

Last is a block headed "Before this sends". It states how many messages will go out, to which recipients, from which account and over how many days, and it lists any contact-confidence warnings. The output ends on a question:

```
### Before this sends

<count> messages to <recipient(s)>, from <account>, over <n> days.
<Any contact-confidence warnings.>

Want changes, or should I queue it?
```